**What scopes does Claude Code ask for during company sign-in to our gateway, and why does `offline_access` get added when I didn't list it?**

Two fields of the managed `inferenceIdpOidc` setting (Claude Code v2.1.347 or later) govern this. `scopes` is a single string of scope names separated by spaces, and its default is `openid profile email offline_access`. You must set it yourself when `bearerTokenType`, the field that picks which token goes to the gateway, is `"access_token"`.

In that access-token mode, the Boolean `appendOfflineAccess` determines whether Claude Code adds `offline_access` to your `scopes`. It defaults to `true`, which explains the extra scope. Set it to `false` if you don't want it appended.